**Q: The Microsoft Clarity plugin for Claude has three tools, right? What are they called?**

Yes, three. The Claude marketplace listing for the Microsoft Clarity plugin, described there as an MCP Server for Microsoft Clarity, names these tools:

```
list-session-recordings
query-documentation-data
query-analytics-data
```

The names line up with the three areas that the listing says the plugin gives AI systems access to. Session recordings correspond to `list-session-recordings`, documentation to `query-documentation-data`, and project analytics to `query-analytics-data`. Two of the names begin with `query` and one begins with `list`, and all three are written in lowercase with hyphens between the words.